Two founders run their own mail server, database and login system on a rented machine to save money. Keeping them patched falls to whichever founder remembers, and neither is a security specialist.

Anthropic's guidance for organizations without a security team, in "Preparing your security program for AI-accelerated offense", is to prefer managed services over self-hosting. A managed service is one that a provider operates on the customer's behalf. Letting a provider with a security team run the database, authentication and email shifts the patching burden to that provider. On the money question, Anthropic says the cost of such a managed service is almost always lower than the cost of one incident. The founders can apply this by moving those three systems to providers that have their own security teams.